**Q: I'm new to this, but I'd guess that the RT (Request Tracker) plugin for Claude has one tool for posting any kind of message on a ticket. Is that how it's set up?**

Not quite. The RT (Request Tracker) MCP (Model Context Protocol) server, listed as a plugin in the Claude marketplace, has two separate tools for that: `add_comment` and `add_reply`. They belong to a group of four tools for creating and changing tickets:

- `create_ticket`
- `update_ticket`
- `add_comment`
- `add_reply`

The first two match the plugin's support for creating and updating tickets, which includes custom fields, custom roles, links, and date fields. The last two match its support for adding comments and replies.